**Q: What do I need in place before Claude can test its own changes, and whose job is it to set that up?**

The job falls to the engineer running the session, says Anthropic's AI-native SDLC playbook (August 21, 2026). This feedback loop, in which Claude checks its work before a person sees it, has no prerequisites. The infrastructure it needs is a test suite and a build that each run locally with one command. If checking work today takes a sequence of commands and some environment knowledge, the playbook advises wrapping it in a single target such as `make test` or `npm test` that exits non-zero on failure. Then list each command, with an example of healthy output, in the Commands section of CLAUDE.md, the repo file Claude reads at the start of a session.